A release manager sees far more changes arriving since her developers adopted AI agents. The queue to get work accepted keeps growing, and she hopes that automated reviewers will clear it.

DoorDash's experience offers a caution. In Anthropic's Office Hours interview with Boris Cherny, co-founder and CTO Andy Fang said that all the code now being shipped brought new problems. People started complaining about how long it takes for code to get merged, and he said many CI/CD processes (continuous integration and delivery) needed to be reimagined or overhauled.

DoorDash invested in AI code review agents to make reviewing easier for people. Fang reported a side effect, though: with so much code, people were "kind of just rubber stamping the code reviews," based on whatever the agent told them. The release manager should weigh that outcome before counting on automated review alone.